# Code review: a bash script that deletes a Skill on Microsoft Foundry

The submitted script calls the Claude API's Delete Skill endpoint through Microsoft Foundry and prints the ID of the removed Skill with `jq`, a command-line JSON reader.

```bash
if [ ${#SKILL_ID} -ne 32 ]; then echo "bad id"; exit 1; fi

curl https://$ANTHROPIC_FOUNDRY_RESOURCE.services.ai.azure.com/anthropic/v1/skills/$SKILL_ID \
    -X DELETE \
    -H 'anthropic-version: 2026-10-21' \
    -H "api-key: $ANTHROPIC_FOUNDRY_API_KEY" | jq -r '.id'
```

**The request is correct.** On Microsoft Foundry the host starts with the Foundry resource name, the path is `/anthropic/v1/skills/` followed by the ID, and the credential is sent in the `api-key` header.

**Remove the length check.** The `skill_id` path parameter is a string that uniquely identifies the skill, and both the format and the length of these IDs may change over time. A test for a fixed number of characters could later reject a valid ID.

**Read `skill_id` instead of `id`.** A 200 response holds a `DeletedSkill` object such as:

```json
{
  "id": "skill_01JAbcdefghijklmnopqrstuvw",
  "skill_id": "skill_01JAbcdefghijklmnopqrstuvw",
  "type": "skill_deleted"
}
```

The `id` field is deprecated. It always equals `skill_id`, so switching fields leaves the printed value unchanged.

**Consider printing `type` as well.** It is the third field of `DeletedSkill`, and for Skills its value is always `"skill_deleted"`, which makes the output easy to recognize as a deletion record.

Revised version:

```bash
curl https://$ANTHROPIC_FOUNDRY_RESOURCE.services.ai.azure.com/anthropic/v1/skills/$SKILL_ID \
    -X DELETE \
    -H 'anthropic-version: 2026-10-21' \
    -H "api-key: $ANTHROPIC_FOUNDRY_API_KEY" | jq -r '.type, .skill_id'
```